**Q: Worst case: fallback to an older Claude model AND the history got rewritten in the same call. Rejected?**

No. As of 2026-09-03, a Claude API request that combines a downgrade with an edit to earlier conversation content returns 200. The setting of `prefix_mismatch_behavior`, which controls how the API responds when the history before a replayed `thinking` block has changed, makes no difference here: both `"error"` and `"drop_block"` gave a 200. Take a conversation that ran on Claude Fable 5.1 and is then sent, edited, to Claude Opus 5. Claude Opus 5 cannot read Claude Fable 5.1's `thinking` blocks, so the API leaves them out of that call. The request succeeds without that reasoning. Anthropic's Preserved thinking page carries the current rule if you need to confirm it later.